**Shipping a helper program with a plugin**

A plugin that includes a command-line helper should store it somewhere like `scripts/deploy` rather than `bin/deploy` before a Claude Enterprise pipeline sends it to the Plugins API. With the second layout, the server answers `400` and stores neither a plugin nor a version. The cause is an upload requirement that forbids every file located under a top-level `bin/` directory.